**Q: Some of our Claude Code `org_claude_code_managed_settings_assignments_updated` records have no `catch_all_profile_id`. Is the Compliance API dropping data?**

An unset value is expected when the list has no catch-all. This activity in the Claude Compliance API feed (`GET /v1/compliance/activities`) records the replacement of the assignment list, which maps user groups to Claude Code managed-settings profiles in ranked order. That list may also name a catch-all profile for users who are in no listed group, but the catch-all is optional.

When the list has one, `catch_all_profile_id` gives that profile's tagged ID, which has the form `cmsp_...`. When the list has none, the field is unset. Its type is optional string or null, so write your code to accept both a missing field and a null value.